A department head opens three student handouts for a poetry lesson and notices that the handout for the strongest readers also has a glossary and sentence supports. She had expected that help to appear only on the sheet for students working below grade level, and she asks whether it is a mistake.

It is intended. The ELA reference of Anthropic's `k12-lesson-differentiation` skill defines its UDL (Universal Design for Learning) defaults as sentence supports and a vocabulary glossary, and it places them in all three student materials, "not Below only." The reference ties this requirement to rubric item O5. These defaults apply silently when the teacher does not specify otherwise. A vocabulary box or sentence supports placed at the top of the page are header-level features, which do not count toward the reference's cap of 1–2 embedded scaffolds per task.